Resources are the app-controlled primitive of an MCP (Model Context Protocol) server. The application's own code determines when resource data is fetched and what is done with it afterwards. Typical destinations for that data are elements of the user interface and added context for conversations. This sets resources apart from tools, which the model controls, and prompts, which the user controls.